**Q: A colleague set the token header on our Inference hooks endpoint and then left. Can an Owner view the value in claude.ai?**

No role can read it there. Custom request headers in Claude Enterprise Inference hooks, up to 16 static headers that let your AI security server authenticate the caller, are write-only. Values are stored encrypted, and after saving the page displays only the header names.

Get the values from wherever your team keeps them, because you must re-enter all of them in three situations:

- When saving any change to the headers.
- Before running **Test connection**, which uses what is in the form and not the saved values.
- After changing the endpoint URL, which clears every stored value so that credentials are never sent to a new destination.